The monthly bill for an online furniture store's support assistant keeps climbing. Most conversations are about delivery windows and assembly steps, yet each one is handled entirely by the team's most capable Claude model. The developer wants to spend less, but a few tangled warranty disputes still need strong reasoning.

A multimodel strategy on Claude Platform is aimed at this cost problem. It pairs a lower-cost model with a frontier model, a highly capable one, so that most tokens are billed at the lower rate. The saving comes from where the volume lands: the cheaper model processes the bulk of the tokens and the frontier model processes a smaller share. The store could give routine traffic to Claude Haiku 5.5, which is suggested for cost-sensitive deployments, and keep the frontier model for the disputes. Benchmark tests built on the store's real prompts and data would show whether quality holds.